**Our Laravel app and our Rails app both need an older Claude model on Amazon Bedrock. Is the Anthropic package alone enough in each?**

Each install pairs the Anthropic SDK with an AWS library and limits the Anthropic version. For PHP:

```bash
composer require "anthropic-ai/sdk:<1.0" aws/aws-sdk-php
```

For Ruby, in the Gemfile:

```ruby
gem "anthropic", "~> 1.0"
gem "aws-sdk-bedrockruntime"
```

The constraints differ by language, below 1.0 for PHP and `~> 1.0` for Ruby, but both select the last major version before API version `2026-10-21`. Claude models numbered 4.6 or lower on the `bedrock-runtime` endpoint don't support that version on Bedrock and can return a 400 error when a request sends it.